A coding assistant keeps its chat replies short with a small `max_tokens` value. When the developer reuses that value to condense a long debugging session, no summary comes back.

The cause lies in how on-demand compaction, a beta Claude API feature for summarizing a conversation on request, treats the limit. `max_tokens` caps the entire call, and any thinking before the summary counts against it. A call that hits the limit returns no summary, so the compaction request needs room for a long one. With the Python SDK and the session stored in `history`:

```python
response = client.beta.messages.create(
    model="claude-opus-5-6",
    max_tokens=16000,
    betas=["compact-2026-09-04"],
    messages=history,
    compaction={"type": "summarize"},
)
```

Claude Opus 5.6 writes long summaries, and 16,000 is the minimum to set for it. At `xhigh` or `max` effort on that model, use at least 64,000 and stream the response.